Noor administers a domain where several teams publish Server Cards, the JSON documents that describe remote MCP (Model Context Protocol) servers. She has been fetching each card by hand and reading the response headers to see whether it is served properly.

The MCP Inspector CLI automates this with `--method server-card/check <target>`, which runs the hosting checks and prints a per-check report without connecting to the server:

```bash
mcp-inspector --cli --method server-card/check example.com --format json
```

The target takes three forms. It can be a card URL, an AI Catalog URL (any URL ending in `/.well-known/ai-catalog.json`), or a bare domain, whose catalog is looked up at `https://<domain>/.well-known/ai-catalog.json`. The first 20 cards that a catalog lists are checked in turn, and any beyond them are reported as skipped. With more than 20 cards, Noor checks the rest by their own card URLs.